# Decision Guide: Should This Agent Use `compaction_control`?

The `compaction_control` parameter in the Anthropic Python SDK (0.74.1 or later) turns on automatic context compaction: when token usage passes a threshold, the conversation history is cleared and replaced with a model-written summary. The questions below follow the guidance that the Claude Cookbook published on November 24, 2025. On Opus 4.6, server-side compaction is the recommended choice, so use this guide for older models or for setups that summarize with a cheaper model.

**Does the task need a full audit trail?** If it must have access to all previous details, do not compact. Summaries inherently lose information, and some details are compressed or omitted.

**Does every step depend critically on exact details from all earlier steps?** Highly iterative refinement of this kind should also run without compaction, since the precise material that a later step needs may not survive summarization.

**Does the workflow rely on a server-side sampling loop?** Server-side web search tools and server-side Extended Thinking fall into this group. As of November 24, 2025, compaction did not work optimally with them, because cache tokens accumulate across sampling loops and can trigger compaction prematurely. The advice was to wait until the limitation is addressed. Client-side tools, file operations, database queries and API calls work best.

**Is the agent working through a large body of data piece by piece?** With three "no" answers above, this is a strong reason to compact. Iterative data processing, where a large dataset is handled in chunks or one entity at a time, is an ideal use. Extended analysis sessions that examine data across many entities belong in the same category.